Uploads to the Claude Files API are multipart-encoded, and a Go developer can label the content with a filename and a content type. In the Anthropic Go SDK (1.65.0 or later, no beta header), the `File` field of `anthropic.FileUploadParams` is typed as an `io.Reader`. To add the name and type to that reader, wrap it with the helper `anthropic.File`, passing reader, filename and content type in that order.

```go
f, _ := os.Open("./upload_me.txt")
defer f.Close()

meta, err := client.Files.Upload(ctx, anthropic.FileUploadParams{
    File: anthropic.File(f, "upload_me.txt", "text/plain"),
})
```